**I took my laptop home, where there's no proxy at all, and new sessions in Claude Desktop on 3P still try the office one. Shouldn't it follow my OS settings?**

This is expected behavior. After Claude Desktop on 3P has received a proxy for the inference endpoint, it goes on passing that proxy to new sessions for as long as the OS or PAC (proxy auto-configuration) answer is a direct connection, a SOCKS proxy, or nothing. Leaving the office network therefore doesn't drop it, and `main.log` shows a `Keeping system proxy` line. Local Code sessions are the exception: when the answer is a direct connection, the app can skip an unreachable proxy for them. Quitting and reopening the app clears the remembered proxy.